A junior associate at a small firm in Milan spends much of her week switching between her AI assistant, where she drafts memos, and a separate research platform, where she checks the law. She wants the research to happen inside the conversation she already has open.

Aptus.AI - NextOS, a plugin listed in the Claude marketplace, is built for that. Its listing says it brings the Aptus.AI legal platform into an assistant, and that what it gives the assistant today is NextOS's legal research. She would add it from the marketplace listing with the "Add to Claude" link, then put her questions in natural language. The plugin requires an Aptus.AI account with an active subscription, so she needs one before it will work for her.